At a hotel, the housekeeping agent notes that room 212 has a broken lamp, and a concierge agent running at the same moment on another machine still doesn't know. A short while later it does. The developer fears a bug.

The delay is how memory stores work in self-hosted Claude Managed Agents sessions. Each session has a working copy, and the SDK worker `EnvironmentWorker` (Python, TypeScript or Go) reconciles it in both directions: remote changes are written to disk, and files the agent changed are uploaded. That happens after tool calls, at most once per sync interval, which defaults to 15 s.

The concierge session therefore sees the note only after both sessions have synced, typically well under a minute. Cloud sessions (`config.type: "cloud"`) see each other's changes almost immediately. Self-hosted memory is not offered on Claude Platform on AWS or Claude Models on Google Cloud (Anthropic managed).